Data retrieval is step three of Claude tool use, the four-step exchange that brings outside information to the model. Here the work belongs to the developer's server: it runs code to fetch the information Claude asked for in the tool request, then sends the result back to Claude. For a weather query, the server calls a weather API and returns the live data. In the Claude with Amazon Bedrock course from Claude Academy, the code that does the fetching is the tool function, and the ToolResult part follows it in the flow.